A broadcast producer watches a screen that lights up when a remote guest enters the Zoom call. He asks his engineer which way of getting notifications from Zoom involves less delay.

The Zoom plugin's guide "Retrieve Meeting Details and Subscribe to Events" (anthropics/knowledge-work-plugins) compares the two server-side options on latency, the delay before an event arrives. According to its comparison, Zoom WebSockets have lower latency because they use a persistent connection: the server connects to `wss://ws.zoom.us/ws` and events arrive as messages on that open link. Webhooks have higher latency because each event is a new HTTP request to the app's endpoint URL.

For the producer's screen, that points to the guide's Pattern 2, which pairs the `zoom-rest-api` and `zoom-websockets` skills. The engineer would handle `meeting.participant_joined` and filter by meeting ID. The comparison ranks the two options without giving timing figures.